# Worked Example: A Zoom Chatbot Token from Request to Revocation

This example follows the `zoom-oauth` skill of the partner-built Zoom plugin in `anthropics/knowledge-work-plugins`. A chatbot uses Zoom's Client Authorization flow, which the skill limits to chatbot message operations.

**Requesting the token.** The app authenticates with its Client ID and Client Secret, joined by a colon and Base64-encoded:

```bash
POST https://zoom.us/oauth/token?grant_type=client_credentials

Headers:
Authorization: Basic {Base64(ClientID:ClientSecret)}
```

Zoom answers with a bearer token scoped to `imchat:bot`:

```json
{
  "access_token": "eyJ...",
  "token_type": "bearer",
  "expires_in": 3600,
  "scope": "imchat:bot",
  "api_url": "https://api.zoom.us"
}
```

**Presenting the token.** Zoom access tokens travel in the header `Authorization: Bearer {ACCESS_TOKEN}`. The skill illustrates that header with the general call `GET https://api.zoom.us/v2/users/me`. Note the switch in scheme: `Basic` with app credentials obtains the token, and `Bearer` with the token calls the API.

**One hour later.** The value 3600 in `expires_in` corresponds to the token's 1-hour lifetime. The response above has no `refresh_token` field, and this flow has no refresh step. The bot repeats the `client_credentials` request to obtain another token.

**Ending access early.** To revoke the token, the app sends `POST https://zoom.us/oauth/revoke?token={ACCESS_TOKEN}` with the same `Authorization: Basic {Base64(ClientID:ClientSecret)}` header. Zoom replies `{"status": "success"}`. The skill notes that this revoke call applies to all authorization types, not just the chatbot flow.